**Q: I administer Claude Tag for our Slack workspace, and we've attached quite a few skills. How can I tell which ones Claude actually uses?**

Look at the Skills view in Claude Tag analytics, which the Claude Code changelog lists as added under version 2.1.311. It shows how often Claude runs each attached skill in Slack channels, and it shows which skills go unused. The same entry says the view comes with Usage links in admin settings. For your question, the view answers both halves: the frequency of runs for each attached skill, and the skills that Claude isn't running.